The editors of a recipe site refine their meal-planning assistant's prompt every few days. They want each new conversation to pick up the most recent edit, and the developer is tired of changing a version number in a config file after every tweak.

With Claude Managed Agents, no number needs tracking. The assistant is an agent, a stored configuration that gains a new version with each update that changes it. A session is a stateful interaction with that agent. Passing the agent's ID as a plain string starts the session on the latest version. In the Python SDK:

```python
session = client.beta.sessions.create(
    agent=agent.id,
    environment_id=environment_id,
)
```

Here `environment_id` identifies the environment, the template used to provision the container where the agent's tools execute. "Latest" means the latest version at session-creation time, so each new meal-planning session gets whatever the editors saved last.